The agent runtime, as defined in Anthropic's forward deployed engineering (FDE) playbook, is the sandboxed environment where an agent runs and its tools execute. Its design must account for isolation, credential handling, and network access. Alongside it, the platform's supporting infrastructure must cover container lifecycle management, session state storage, and observability. The FDE team says that investing time in these components early cuts the time later spent on production setup.